**`max_tokens must be greater than thinking.budget_tokens`**

In Claude Code, this 400 error means the extended thinking budget you configured is larger than the maximum response length. With the budget over that limit, nothing remains for the actual answer.

```text
API Error: 400 ... max_tokens must be greater than thinking.budget_tokens
```

To fix it, raise the `CLAUDE_CODE_MAX_OUTPUT_TOKENS` environment variable to a value above the thinking budget.